**Following a broadcast viewer's join status in the Zoom Video SDK for Windows**

A change in a viewer's join status during broadcast streaming is reported by the Zoom Video SDK for Windows as a `ZoomVideoSDKStreamingJoinStatus` value. An app receives that value by overriding a method in the class it derives from `IZoomVideoSDKDelegate`. The method sits with the start, stop and status broadcast callbacks and is named `onStreamingJoinStatusChanged`.

```cpp
void onStreamingJoinStatusChanged(ZoomVideoSDKStreamingJoinStatus status) override {}
```